A hotel group's retry queue never empties. The worker downloads cloud Claude conversations, and a few session IDs fail with a 404 on every attempt, so the developer wants to know what the error can mean.

The worker calls the Compliance API's remote session messages endpoint, `/v1/compliance/apps/sessions/remote/{session_id}/messages`, which is available to Claude Enterprise organizations. Remote sessions include those that run in the cloud in Anthropic-managed environments. The endpoint answers `404 Not Found` in four cases:

* The session's status is `pending`.
* The session has been deleted.
* No session with that ID exists.
* The session is in an organization that the key cannot read.

A 404 therefore doesn't prove that the ID is wrong. The developer can check the session's `status` and `organization_uuid` from the remote session list, and confirm which organizations the Compliance Access Key can read, before deciding how to treat each failure.